`connect-token` is the key under which a self-stored connect token is saved in a new Kubernetes Secret, on a Helm install of a Claude Enterprise MCP tunnel. After a leak, this command creates that Secret in the `mcp-tunnel` namespace with a timestamped name:

```bash
(
  printf 'Connect token: '; read -rs TOKEN; echo
  [ -n "$TOKEN" ] && printf %s "$TOKEN" |
    kubectl -n mcp-tunnel create secret generic "tunnel-connect-$(date +%Y%m%d%H%M)" \
      --from-file=connect-token=/dev/stdin
)
```

The `[ -n "$TOKEN" ]` test skips creation when the token is empty. `kubectl` prints the new Secret's name. An install with another name uses it in place of `mcp-tunnel`.